**`/autofix-pr` and auto mode in Claude Code**

`/autofix-pr` is a Claude Code command that starts a cloud session. Claude Code 2.1.359, released January 5, 2027, changed the mode that this session begins in: the command started launching it in auto mode. The release made one exception. When auto mode is turned off, `/autofix-pr` does not start its cloud session in that mode.